# Why Claude Code server-managed settings are a client-side control

Server-managed settings are the configuration that an Owner or Primary Owner of a Claude for Teams or Claude for Enterprise organization defines in the claude.ai console. Claude Code fetches them from Anthropic's servers at startup and refreshes them hourly during a session. They centralize policy, but the client is what applies that policy, so they do not form a security boundary. On an unmanaged device, a user can bypass them without admin or sudo access.

Several weaknesses follow from that design.

**The local cache.** Claude Code keeps a cached settings file. If a user edits it, the tampered contents can apply at startup. The exception is the set of values that Claude Code withholds until the server confirms the payload. Deleting the file has a different result: Claude Code behaves as it does on a first launch.

**The binary.** Anyone able to run a modified Claude Code client can get around every client-side control, and server-managed settings are one of them. An unmodified but old client is also a gap, since versions released before server-managed settings existed neither fetch nor apply them.

**The network path.** The settings travel over the network, so intercepted or redirected traffic, or disabled TLS validation, can change what the client receives.

An organization that needs stronger enforcement guarantees should use endpoint-managed settings on devices enrolled in a mobile device management (MDM) solution. These are deployed to the device through MDM configuration profiles, registry policies or managed settings files, and the operating system can protect the settings file from modification by the user.